Earnings Previews, a skill in the S&P Global Plugin, generates a structured preview of an upcoming earnings report. The preview includes consensus estimates, recent guidance, analyst sentiment and key things to watch, all sourced from S&P Capital IQ. It requires an S&P Global LLM-ready API subscription. The example prompt in the plugin's README is "Give me an earnings preview for Salesforce."